**We already have a checkout flow that we like. Does adopting the Claude for commerce shopping agent mean replacing it?**

No, the design keeps it. The shopping agent's job ends at filling the cart and handing off to your checkout. For the hand-off, it stages a summary that the customer confirms inside your app. The backend interface that the agent uses has no method that places an order or moves money.

If your checkout is a hosted page, note how its URL travels. Your back end returns the URL and the host renders it for the customer. It never passes through the model.